# Predict What Gets Sent: Five Values in the `ant` CLI

Anthropic's `ant` CLI turns flags and stdin bodies into Claude API requests. For each value below, decide what reaches the API before reading the answer.

**1. A stdin body contains `system: "@./prompt.txt"` on `ant beta:agents create`.**
The contents of `prompt.txt` are sent. A string beginning with `@` is a file reference in two places, a stdin body and a structured flag value, and it should be quoted. One exception applies to stdin bodies: some nullable strings inside an object, such as `agent.system` on `beta:sessions create`, send the path as text.

**2. The same path is given to the scalar flag: `--system @./prompt.txt`.**
The path itself is sent. Plain scalar flags do not expand `@path` reliably, and `--system` on `beta:agents` is one that passes it through as written.

**3. A YAML stdin body needs the text `@oncall` as a value.**
Left as `"@oncall"`, the string is treated as a reference to a file named `oncall`. The literal form escapes the first character as `\@`, either unquoted or in single quotes: `\@oncall` or `'\@oncall'`. In a JSON body, the escape is `\\@`.

**4. A structured flag value references a PDF as `"@./scan.pdf"`.**
Base64 data is sent, because `ant` encodes binary files automatically. The choice can also be forced: `@data://` selects base64 and `@file://` selects text.

**5. A script runs `ant files upload --file ./report.pdf`.**
The file is uploaded. `--file` natively takes a file path, so the bare path is correct and no `@` is needed.